# Troubleshooting: `compactBeforeNextTurn()` didn't compact, or threw

These entries apply to the tool runner (`anthropic.beta.messages.toolRunner()`) in the Anthropic TypeScript SDK with the `compact-2026-09-04` beta. There, `runner.compactBeforeNextTurn()` schedules a compaction, which replaces the message history with a summary.

**A warning was logged and the history is unchanged.** The API may have returned no summary. In that case the runner warns and leaves its messages as they were.

**The run ended on a cut-short turn and a warning appeared.** When the final turn stopped early, for example with `stop_reason: 'max_tokens'`, the pending compaction is skipped if that turn holds tool calls that never ran, or if it can still be resumed. With the resumption beta (`resumption-2026-10-08`), the skip also happens when the turn's last complete block is thinking, a server tool's call or a server tool's result.

**The loop ended and no compaction message arrived.** Two exits drop a pending compaction: `max_iterations` ending the run after a turn with tool calls, and a `break` out of your `for await` loop.

**The call had no effect at all.** Check which message you were handling. While your loop body is processing the compaction response (`stop_reason: 'compaction'`), `compactBeforeNextTurn()` does nothing, which keeps a token threshold from compacting twice.

**`pushMessages()` or `setMessagesParams()` threw.** During that same loop body, pushing messages or replacing `messages` throws, since the compaction response is about to replace them. Changing other params is still allowed. Skip message edits for that iteration:

```ts
for await (const message of runner) {
  if (message.stop_reason === 'compaction') continue;
  // message edits go here
}
```

**`compactBeforeNextTurn()` itself threw.** Look for a `compact_*` edit in `context_management`, which causes this call to throw.